At month's end, a controller at a construction company sees that a Claude spending cap went up. He has two questions for the developer who runs the account: who asked for the raise, and who signed off on it?

The Claude API keeps these as separate types on a spend limit increase request. `SpendLimitIncreaseRequestActor` records who submitted the request, and `SpendLimitIncreaseRequestResolvedBy` records who approved or denied it. Both have the same two possible forms:

```
SpendLimitIncreaseRequestActor = SpendLimitUserActor or SpendLimitScopedAPIKeyActor
SpendLimitIncreaseRequestResolvedBy = SpendLimitUserActor or SpendLimitScopedAPIKeyActor
```

In the `IncreaseRequestApproveResponse` object, the submitter is in the `actor` field and the approver or denier is in `resolved_by`, which can be `null`. The developer's report should handle a `SpendLimitUserActor` or a `SpendLimitScopedAPIKeyActor` in either place.